The billing cycle of a Claude Max, Ultra, or Team plan sets the lifetime of its included Claude API credits. New credits arrive each cycle, shortly after the plan payment is processed, and any unused amount expires when that cycle ends, with no rollover. Annual plans follow a monthly rhythm instead: credits both arrive and expire monthly.